A platform architect named Tunde is connecting one agent to Gmail, Slack and PagerDuty through MCP servers. He wants a single promise to write into his design: that notices from all three arrive under the same ordering and consistency rules.

The fitting tool for those subscriptions is the MCP Events extension, which delivers upstream occurrences to subscribed clients, but as defined in SEP-3415 (created 2026-10-05) it makes no such promise. There is no unified consistency model at the MCP layer. Gmail, Slack, PagerDuty and other upstream systems each have their own, and one shared model would be either too weak to be useful or too strong to implement across such different backends. Tunde should therefore treat consistency as a property of each server. Where he needs a stronger guarantee, the server can implement it itself.